Anthropic has just flipped a publisher's Standard and Premium seats to usage-based Claude Enterprise seats, and Lucía, the IT lead, needs to tell management whether everything landed correctly. Four checks answer that question.

First, in Organization settings → Billing, she confirms that the number of Claude Enterprise seats matches her expectations. Second, in Organization settings → Members, she spot-checks that users are assigned the Claude Enterprise seat. Third, in Organization settings → Usage, she verifies that the org-level and individual spend caps carried over. The fourth check applies only to organizations using SCIM, which provisions accounts from an identity provider, with group mappings enabled: she confirms that group assignments reference the new seat type. Seats convert in place, so she has no invites to re-send.